App-store reviews arrive by the thousand, and a product team's agent on `claude-sonnet-5-5` sorts them into themes. Its Python code periodically deletes old messages, inserts a digest, and keeps the latest few exchanges. To work out tokens spent, the developer added up everything: deleted messages, digest and kept exchanges.

That sum is too large. The agent uses task budgets (beta, header `task-budgets-2026-03-13`), an advisory token countdown for an agentic loop, and passes `remaining` so the countdown survives the rewrite. The spent figure must cover removed messages only. The server itself counts whatever is still present in the messages sent, the digest included, so those tokens are left out:

```python
# Removed messages only: no digest, no retained exchanges
tokens_spent_so_far = 45000

output_config = {
    "task_budget": {
        "type": "tokens",
        "total": 128000,
        "remaining": 128000 - tokens_spent_so_far,
    },
}
```

Including them would subtract tokens that the server also counts, showing Claude less budget than it really has.